Last month a sailing route assistant was a single agent. This month its developer added helpers for weather and tides, and she also wants a senior model on call for hard decisions. Her draft lists that model as a third helper.

It belongs elsewhere. Claude Managed Agents (beta) calls this on-call model the advisor, and it is declared only as the `advisor` member of the agent's `multiagent` block:

```python
"advisor": {"type": "enabled", "model": "claude-opus-5-6"}
```

It is never an entry in `subagents.predefined_agents` or in `workflows.predefined_agents`. The roster, meaning the list of subagents that a coordinator delegates to, is a separate setting. An advisor works with a roster or without one, so the same line would have served last month's single agent and serves the new version with its weather and tide helpers. In either setup, the session's primary thread is the one that consults it.